Setting `subject` on a `gcp_service_account_key` credential changes which identity Claude acts as when it calls Google APIs through a Claude Tag Bundle. The value is the email address of a Google Workspace user, and Claude acts as that user. The field is optional: when it is left out, Claude acts as the service account. Using it depends on domain-wide delegation, which the service account must have and which a Google Workspace administrator grants. C# and Go call the field `Subject`. The Claude Tag API is a beta for Claude Enterprise organizations only.